**Welcome note for an engineer joining a Rust team that uses Claude**

Our services reach the Claude API through the Anthropic Rust SDK, and there are four things to know before your first pull request.

Check your toolchain first. The SDK requires Rust 1.94.1 or later, so an older compiler has to be updated before you start.

Treat upgrades with care. The SDK is in beta, and until it reaches version 1.0 a minor release can contain breaking changes. When someone bumps the dependency, we rebuild and review the affected code instead of assuming that a minor version is safe.

New crates get the library with `cargo add anthropic`. Expect async calls throughout, and expect a concrete Rust type for each request you send and each response you receive.

You will see clients created in two styles. Where nothing has to be set in code, we take a ready client:

```rust
let client = Client::from_env()?;
```

Where the code supplies settings, such as the API key, we start from the builder and finish with `build()`:

```rust
let client = ClientBuilder::from_env()
    .api_key("my-anthropic-api-key")
    .build()?;
```

The string above is only a placeholder.

Finally, find out what kind of key you were given. A personal or service account key that is scoped to the organization needs the workspace ID sent along in the `anthropic-workspace-id` request header. The Rust SDK has a per-request option for choosing the workspace, so the choice can be made call by call. The SDK's authentication options also include Workload Identity Federation.